When a PHP deployment switches the platform it uses for Claude, the credentials in its environment change too. On Microsoft Foundry the key belongs in `ANTHROPIC_FOUNDRY_API_KEY`, which is where the Anthropic PHP SDK's `Foundry\Client` looks. On Amazon Bedrock the environment supplies AWS credentials, picked up by `MantleClient` provided `composer require aws/aws-sdk-php` has been run. For the direct Claude API, an `ANTHROPIC_API_KEY` variable or a configured credential like an `ant auth login` profile serves `Anthropic\Client`.

```php
use Anthropic\Bedrock\MantleClient;

// AWS credentials come from the environment
$client = new MantleClient(awsRegion: 'us-east-1');
```